**A short tool list for a long list of jobs**

While cataloguing her company's integrations, Mei-Ling looks at the link between Claude and nCino and counts only two tools. She wonders how two can cover documentation, releases and configuration, and whether her team must reinstall whenever something is added.

The nCino MCP connector exposes exactly these tools:

```
search
execute
```

Together, `search` and `execute` discover and invoke the underlying nCino capabilities. Those capabilities include searching help documentation and known issues, reviewing release contents, and inspecting configuration such as flows and validation rules. They sit behind the two tools and are found and called through them.

This design also answers her second question. Because capabilities are discovered through the tools, new capabilities become available without reinstalling the connector. Mei-Ling can record two tool names in her catalogue and leave reinstallation for new capabilities out of her maintenance plan.